**Our lab is new to Claude Science. What can we actually do together in it, and who decides what we're allowed to share?**

Claude Science in Claude supports three kinds of teamwork. You can share an analysis, either as a whole chat or as a single result such as a figure or table. You can write up results together in a Claude Doc. And you can give the lab common ground to build on: shared projects with the same files and instructions, skills that save a pipeline's steps, and plugins that bundle several skills with their connectors.

On Team and Enterprise plans, an Owner controls which kinds of sharing are on. If one kind isn't working for you, ask an Owner to check the organization's settings. Sharing projects, skills, and plugins needs a Team or Enterprise plan.